For a crossword-clue generator, a developer wants two different messages in the setup wizard: "no such model" and "your account can't use that model." The plan is to read the Claude API's error text and choose between them.

That plan cannot work, because the error text does not carry the distinction. The Claude API does not reveal whether a model exists to callers who cannot use it. An invented model ID and a real model that is unavailable to the organization produce the same HTTP 404, with error type `not_found_error` and a message that starts with `model: <id>`, where `<id>` is the ID that was sent.

The wizard should therefore show one message covering both cases, such as "this model is unknown or not available to your organization." To offer valid choices afterward, it can call `GET /v1/models`, which lists the models the organization can use.